# Working out which unread emails need attention

A pile of unread messages can be cut down to three groups: noise that one selection archives, items Claude can take care of for review, and action items that need the mailbox owner, each explained in a single line. Attachments are read along with the unread mail. Asking Claude what needs attention starts the sort. This is the triage capability of the Claude for Outlook add-in, which Pro, Max, Team, and Enterprise plans and third-party platform connections include and the Free plan does not. Shared mailboxes and mailboxes opened as a delegate are not supported.